A board game rules assistant upgrades hard disputes to `claude-opus-5-6` partway through a chat. Its continuous integration check demands that nothing ever be reported as dropped, so it goes red on those upgrade sessions although the code left the history untouched.

The check is too broad. With the beta header `thinking-binding-controls-2026-08-01`, the Claude API lists affected thinking blocks in `input_transformations`, and entries with `model_binding_mismatch` or `organization_binding_mismatch` are expected after a model switch. A test of the prefix check, which verifies that the content before a thinking block is unchanged, should fail on one reason only. With the Python SDK:

```python
entries = response.input_transformations or []
bad = [e for e in entries if e.reason == "prefix_binding_mismatch"]
assert not bad
```

Here `response` comes from `client.beta.messages.create` with the beta passed in `betas`.